# How the Compliance API and Access Transparency depend on each other

Two separate mechanisms are involved when an organization checks whether Anthropic staff have seen its data on Claude Platform. Access Transparency produces the record: each view of data within its coverage becomes an `anthropic_access` event. The Compliance API delivers the record, because those events arrive in its Activity Feed.

Reading needs the Compliance API, while recording does not. If the API is turned off, Anthropic continues to record Access Transparency events, and they become readable when the API is on again. The organization's other activity is treated differently. It goes unrecorded for as long as the API is off, and the gap is permanent.

Getting read access depends on the platform. Everywhere except Claude Platform on AWS, you set up the Compliance API and then create a key that is able to read the Activity Feed. Either a Compliance Access Key or an Admin API key serves. With the key in hand, you read the `anthropic_access` events from the feed.

Claude Platform on AWS uses AWS credentials in place of such a key. There, the API is enabled through the **Compliance API** toggle on the Claude Console's Compliance page (platform.claude.com/data-controls/compliance). The IAM principal that changes it must hold `aws-external-anthropic:UpdateComplianceSettings` on `Resource: "*"`, an action that is part of the `AnthropicFullAccess` policy.

When an `anthropic_access` event appears, it tells you that someone at Anthropic viewed your data. The reason codes give the explanation for the access, and the transparency log lets you verify the events themselves.